Tomás maintains the data pipeline at an insurance broker. When his hourly Claude cost export comes back with fewer hours than he asked for, his script reads the last timestamp, shifts the start date forward and asks again.

The Claude API's legacy Get Cost Over Time endpoint, `GET /v1/organizations/analytics/cost_report`, has pagination for this. A page holds at most `limit` time buckets, and the way to continue is to pass the value of the previous response's `next_page` field as the `page` query parameter:

```
GET /v1/organizations/analytics/cost_report?starting_at=2026-03-01T00:00:00Z&bucket_width=1h&page=<next_page value>
```

The cursor is opaque, so the script should pass it along unchanged rather than parse or construct it. The endpoint serves Claude Enterprise organizations and needs an API key with the `read:analytics` scope; new integrations should call `GET /v1/organizations/analytics/cost`.